**Q: Does Anthropic's Small Business plugin give Claude any guidance for when a customer asks for a refund they aren't owed?**

Yes. The ticket-deflector skill in the Small Business plugin, published in the GitHub repository anthropics/knowledge-work-plugins, ships a worked reference example at `small-business/skills/ticket-deflector/reference/examples/deny-refund-request.md`. It follows a made-up customer, Deb Whitaker, who wants her money back on a stand mixer bought fourteen months earlier, while the written policy allows returns for only 60 days. The example walks through declining the refund, offering a manufacturer warranty claim in its place, and wording the reply so that a long-standing customer stays. It calls this "the harder case," because the reply says no "and it still has to keep the customer."